**Enterprise-managed authorization in Claude: a briefing for IT teams**

On June 18, 2026, Anthropic's Claude changelog announced enterprise-managed authorization as a beta. The feature lets admins provision MCP connectors for a whole organization through the organization's identity provider, abbreviated IdP. An identity provider is the system that holds an organization's logins, groups and roles. Okta is the first one supported.

The arrangement divides into an admin's side and a team's side. On the admin's side, a connector is authorized a single time. On the team's side, access follows from the IdP groups and roles that already exist, so the structure the organization keeps in its identity provider decides who receives the connector. People in those groups find the connector in place the first time they open Claude. The changelog entry's headline describes the purpose this way: "Give teams access to connectors automatically through your identity provider."

Availability came with conditions at the announcement. Enterprise-managed authorization was released in beta, for the Team and Enterprise plans, and an organization on one of those plans needs to apply for access. Anthropic files the feature under the Claude product and lists IT and admins as the department it serves.

In brief, as of June 18, 2026: the status is beta, the plans are Team and Enterprise, access is by application, and the first identity provider is Okta.